Reasoning and record lookups need no separate requests when a Python stock agent talks to `claude-opus-5-6`. The tool definition (`get_record`, a dict describing a lookup by ID) goes in the `tools` list, and a second argument in that same Claude API call enables the reasoning:

```python
def send() -> Message:
    return client.messages.create(
        model="claude-opus-5-6",
        max_tokens=16000,
        thinking={"type": "adaptive", "display": "summarized"},
        system=SYSTEM,
        tools=[get_record],
        messages=messages,
    )
```

`client` is an `anthropic.Anthropic()` instance, `SYSTEM` holds the system prompt text and `messages` holds the history. The argument that enables reasoning is `thinking`, and `"type": "adaptive"` selects adaptive thinking.